Events limited to a single Zoom meeting are available from two of the five subscription types compared in the event-subscription guide of the Zoom plugin for Claude. One delivers nothing beyond events for the joined meeting, and that is the Meeting SDK. The other delivers events and media for one specific meeting, and that is RTMS, the option used for real-time media events.